**Public leaderboards tell us little about our codebase. My understanding is that Warp lets us evaluate agents on our own work and compare setups. Correct?**

Correct. Warp's Claude Marketplace listing includes benchmarking and evaluating agents among the things a team can do, and it says the tests can run on the team's own tasks. The listing names two things that can be compared, models and agent harnesses, and three things that can be measured: cost, quality and performance. This fits with the rest of Warp's description as an open platform for cloud software factories that works with any model or harness, since a team with that choice can test the candidates against its own tasks.